**Planning reorders from real sales, with owner approval**

A shop owner who wants to know what to restock can have the answer built from sales history: daily selling rates over the past 7 and 28 days, a deliberately cautious date on which each item runs out, an order quantity covering 60 days, and draft purchase orders with matching vendor emails. Those drafts stay drafts, because no order goes out and no supplier is contacted without the owner's approval. The skill that does this is inventory-planner, part of the Small Business plugin that Anthropic keeps on GitHub at anthropics/knowledge-work-plugins.